**`fail_on` in the Claude Security GitHub Action**

`fail_on` is the input of the Claude Security GitHub Action (the Claude Security plugin for Claude Code in CI) that sets which findings fail the job. It has five values. `confident-high` fails on CRITICAL or HIGH findings of high confidence; `high`, the default, on any CRITICAL or HIGH; `medium` on any CRITICAL, HIGH or MEDIUM; `any` on any finding; and `never` on no finding. Those findings block the merge only if the `claude-security` job is a required status check.

```yaml
fail_on: medium
```